**Q: TikTok for Business plugin for Claude: how many tools, and what are the names like?**

The plugin's listing in the Claude marketplace names 24 tools. The names are lowercase words joined by underscores, and these six are among them:

- `advertiser_info_get`
- `auth_advertiser_get`
- `bc_get`
- `identity_get`
- `identity_video_get`
- `page_get`

Of the 24 names, 22 end in `_get`. The two exceptions are `file_image_ad_search` and `smart_plus_ad_create`. The tools come from the TikTok for Business MCP Server, which the listing describes as a standardized bridge built on the Model Context Protocol (MCP) for connecting Claude directly to the TikTok Ads platform.